By default, Legacy ZDR and EFS ZDR (forms of zero data retention) exclude Claude's web fetch tool from `web_fetch_20260209` onward, because those versions use dynamic filtering: code that Claude runs on fetched content before the content reaches the context window. Filtering can be switched off with one property, `allowed_callers`, given the value `["direct"]`. Zero data retention restrictions on Covered Models apply to the tool as well. In the Python SDK, the `tools` argument of `client.messages.create` looks like this:

```python
tools=[
    {
        "type": "web_fetch_20260318",
        "name": "web_fetch",
        "allowed_callers": ["direct"],
    }
]
```